The Adversity Response Planning skill in Anthropic's Bio-Research plugin illustrates "upgrading", meaning improving a project while fixing its problem, with an example titled "Your Cell Type Can't Be Isolated". The fix is to develop a new isolation method. The upgrade is to make that method work for a whole class of cell types. The result, according to the skill, is a better project in the form of a technology paper, plus the original biology.